The self-hosted Agent Proxy for Claude Code is offered in beta, as announced on December 18, 2026, to eligible organizations on Team and Enterprise accounts that run Claude Code on self-hosted runners. It also has a prerequisite: Claude Tag must be set up. Anthropic points organizations to its setup docs to get started.